Colleagues in the same organization can be let into a classic Claude Cowork project at one of two levels, "Can view" or "Can edit", and the access can be adjusted or taken away afterward. This is project sharing, offered on Team and Enterprise plans and identical to how projects in Claude are shared. Enterprise plans also have group sharing, which is in beta. No sharing is possible for a project on the new version of projects (beta).